**A colleague already registered the bucket**

Two admins share the work of setting up customer-owned storage for Enterprise Frontier Safeguards (EFS), a beta feature. One registers the Amazon S3 bucket through the Admin API, and the other later tries the same thing without knowing. Anthropic turns down the second request, because a bucket can't be registered twice. The second admin needs the existing External Storage record instead of a new one, and can find it by listing the records with `GET /v1/organizations/external_storage`.